# Troubleshooting gaps in a Compliance API export

**Symptom: files are missing, and logs show a 400 error.** A chat message lists its generated files in a `generated_files` array. Until December 11, 2026, the Compliance API's generated-file download and metadata endpoints had a bug that refused IDs beginning with `claude_file_`. The response was a 400 with this text:

```
Invalid claude_gen_file_id format
```

An export that hit the error could end up without those files. Both endpoints now accept every ID that appears in the array.

**Fix.** If you recorded the rejected IDs, send them again. If you no longer have them, export the chats once more and download whichever files you lack. No change is required in an integration that passes these IDs to the file endpoints.

**Symptom: a member shows no saved instructions.** The Compliance API's user preferences endpoint is in beta, and as of January 5, 2027 it withholds the saved instructions of certain members. The group affected is some of the members who were part of a domain claim, or who started moving their personal account's data into an organization.

**What to conclude.** For these members the endpoint makes it look as though no instructions exist. That remains the case even when the member saves new instructions afterward, so asking the person to save again will not make them appear. An empty result from this endpoint is not proof that the member has saved nothing.

**Telling the two apart.** The file problem announced itself with an error and is repaired by retrying or exporting again. The instructions case is the endpoint's current behavior and shows up as an apparent absence of data.